**What are the usual ways people get brand voice enforcement wrong in Tribe AI's Brand Voice plugin?**

Tribe AI's Brand Voice plugin for Claude Cowork names four in "Voice Constant, Tone Flexes", a reference file of its brand-voice-enforcement skill. The first is applying all voice attributes at maximum intensity. The second is confusing voice with tone, where voice means the brand's fixed personality and tone means how it speaks in a given moment. The third is rigid enforcement over natural flow. The fourth is ignoring the audience. The file presents these as its common enforcement mistakes, and they rest on its central model: voice stays constant, while tone flexes by context along formality, energy and technical depth.